# Annotated trace: one Claude API agent run, seen from the harness

This illustrative trace follows a coding agent that is looking for uses of a deprecated function. The harness is the application code that executes Claude's tool calls. The request enables adaptive thinking on a model that supports it:

```json
{ "thinking": { "type": "adaptive" } }
```

**First configuration: bash only**

| Step | Tool | What the harness receives |
| --- | --- | --- |
| 1 | bash | a command string containing `grep` |
| 2 | bash | another command string containing `grep` |
| 3 | bash | a command string containing `git push` |

*Note on thinking.* Adaptive thinking interleaves reasoning with tool use automatically, so Claude can think about one result before it issues a later call. The developer adds nothing to make that happen.

*Note on shape.* All three rows look alike to the harness. Bash gives Claude the reach to perform almost any action, and the price is that every action arrives as one opaque string.

*Note on scheduling.* Steps 1 and 2 only read files and could safely overlap, while step 3 is unsafe to run in parallel. The harness cannot tell these apart when both come through bash, so it has to run the commands one at a time.

**Second configuration: bash plus search tools**

| Step | Tool | Scheduling |
| --- | --- | --- |
| 1 | `grep` | parallel-safe |
| 2 | `glob` | parallel-safe |
| 3 | bash (`git push`) | serialized |

Here `grep` and `glob` are dedicated tools, each tied to a single action and carrying typed arguments. Since both are read-only, the developer can mark them parallel-safe, and the harness may run them together. The push still travels through bash and still runs serially.